**Net deposit or gross sales: which figure to compare**

The gross sale total is the wrong number to match against a payout whose processing fees were already removed. The right one is the net bank deposit recorded in QuickBooks. Anthropic's Small Business plugin applies this rule, through its month-end-prep skill's settlements reference, to two payment processors that take their fees out ahead of the payout: Square and Stripe.